**Claude apps gateway: upgrades and schema migrations**

Claude apps gateway, which an organization deploys as a container between the Claude Code CLI and its model upstreams, runs as stateless replicas. A rolling restart therefore loses no gateway state. During an upgrade, the new binary migrates the database schema when it boots. During a rollback, the prior binary ignores any migrations it doesn't know. Configuration needs more care than the schema does, because a prior binary can fail to boot on a config key that a later release added.